**What the user sees while an MCP server samples with tools**

Before the first tool-enabled `sampling/createMessage` request reaches the language model, the MCP client in the example flow shows it to the user, who approves or modifies it. The user next reviews the tool calls that the model asked for, later approves the follow-up request containing tool results, and finally approves the answer before the server receives it. This is human-in-the-loop review; MCP mandates no particular interface for it. The flow assumes the `sampling.tools` capability. New implementations SHOULD NOT adopt sampling, which protocol version `2026-07-28` deprecated.